A growth marketer hands every interested prospect through several teams: one buys the ad, another builds the page, a third follows up. He asks whether anyone has tried giving the entire path to software. Cox Communications and Accenture were piloting exactly that as of Anthropic's case study dated June 29, 2026, which called it Cox's most ambitious system. Their agentic go-to-market capability runs from a prospect's first signal all the way to contract close. It generates and places ads through Amazon Ads, builds a tailored landing page for each prospect, and moves the opportunity along on its own. The marketer should note the status: the system was still in pilot and still being built at that date.